You may want to supply the certificate authority (CA) for a Claude Enterprise MCP tunnel without taking on server certificate renewals. That split is possible: after you create the CA and an Owner adds it, the setup component in the deployed tunnel stack issues and renews the server certificate. The deployment holds the CA key in this arrangement, which is the option called your own CA.